Two agents power a language-learning app: one on `claude-haiku-4-5-20251001` writes flashcards, and one on `claude-opus-5-6` writes grammar units. The developer wants both to keep revising until their output passes a checklist, and wonders whether either must change models.

Neither must. Outcomes in Claude Managed Agents (beta), which let a session iterate toward a target graded against a rubric, support both. The supported models are:

- Fable: `claude-fable-5-2`, `claude-fable-5-1`, `claude-fable-5`
- Mythos: `claude-mythos-5-2`, `claude-mythos-5-1`, `claude-mythos-5`, `claude-mythos-preview`
- Opus: `claude-opus-5-6`, `claude-opus-5-5`, `claude-opus-5`, `claude-opus-4-8`, `claude-opus-4-7`, `claude-opus-4-6`, `claude-opus-4-5-20251101`
- Sonnet: `claude-sonnet-5-6`, `claude-sonnet-5-5`, `claude-sonnet-5`, `claude-sonnet-4-6`
- Haiku: `claude-haiku-5-5`, `claude-haiku-4-5-20251001`

Two IDs in that list carry a date suffix, the ones for Haiku 4.5 and Opus 4.5.